A session in Claude Managed Agents (beta), served under `/v1/sessions`, is a stateful resource. The practical effect is on retention: the session's transcripts persist until you delete them. This statefulness is part of the product's data handling terms, under which Managed Agents is not eligible for zero data retention (ZDR), except for self-hosted Managed Agents under Legacy ZDR.